# From Diligence to Closing Checklist: The Sequence of the material-contract-schedule Skill

The material-contract-schedule skill, in the corporate-legal plugin of anthropics/claude-for-legal, produces the disclosure schedule of Material Contracts for a purchase agreement. The stages below show what the skill receives, what it passes on and where its role stops.

**Before the skill runs.** The definition of Material Contract is found in the purchase agreement, and the skill does not decide it. The rep, meaning the representation that the schedule lists all Material Contracts, is also in the agreement. The skill does not draft that rep and only fills in the schedule to which it refers.

**Input arrives.** Contract-level findings come from diligence-issue-extraction. These findings are what the skill works from.

**Drafting period.** Two working documents can exist at this stage: a pre-delivery draft of the schedule and the consent overlay, which is the table of scheduled contracts that need consent. The skill says that both are derived from privileged diligence materials and therefore inherit the privilege and confidentiality status of those materials. It warns that "distribution beyond the privilege circle can waive privilege."

**Consents are identified.** The skill's part is to track which consents are needed. It does not obtain them.

**Handoff.** Consent items pass to closing-checklist, where they are placed on the checklist.

The skill's three stated limits fall at two points in this sequence. The materiality definition and the rep belong to the purchase agreement, and the obtaining of consents lies beyond the tracking that the skill performs.